Paying less for tool definitions that are resent on later requests is possible on Claude Platform without removing a single token from context. The definitions still fill the same part of Claude's context window, and only the amount charged for them on subsequent requests goes down. The feature responsible is prompt caching, which reduces the cost of those tokens and not their number.